A compaction that fails in the Claude beta Messages API yields no summary of the earlier context. A block representing that failure is handled by the server as a no-op, so it has no effect when sent in a request. Code that handles such blocks must not replace the missing summary with `""`, since empty string content is not permitted. The failure is expressed by a null `content` on the block with `type: "compaction"`.

```json
{"type": "compaction", "content": null}
```